A developer has joined a team that builds business applications on SAP's programming framework. Her first week goes to hunting through the project's data models and flipping between browser tabs of framework documentation, and she wonders whether an AI assistant could help with that lookup work.

The Claude marketplace on claude.com lists a plugin aimed at this kind of project: the SAP CAP MCP Server. CAP stands for SAP Cloud Application Programming Model. According to its listing, the server provides AI-assisted development of CAP projects, and it enables two kinds of search, one over CDS models and one over CAP documentation. Those are the two places where she has been looking by hand.

To get it, she opens the plugin's page at https://claude.com/marketplace/plugins/sap-cap-mcp-server and selects the "Add to Claude" link, which opens in a new tab.